A team times its Claude API classifier before and after a change and sees the same number of seconds, though spending has fallen sharply. The classifier's prompt is short, so skipping the reprocessing of its prefix saves too little time to show up in measurement. This outcome is consistent with prompt caching working as intended. For this workload the feature should not be counted as a latency gain, and the decision to keep or drop it rests on what it does for cost.